**Keeping Claude working until `tsc` passes**

To prevent Claude from finishing a turn in Claude Code while type errors remain, two things must happen: the check has to exit with code 2, which blocks the stop, and the errors have to reach stderr, because that text is returned to Claude as the explanation. A `Stop` hook in `.claude/settings.json` does both, using `1>&2` for the redirect and `|| exit 2` for the block:

```json
{"hooks": {"Stop": [{"hooks": [{"type": "command", "command": "pnpm tsc --noEmit 1>&2 || exit 2"}]}]}}
```

Test it by adding a type error and asking Claude a question. Claude gets the compiler errors and continues, subject to Claude Code's cap on repeated blocks.